**Where do the four minutes go? A timing account of an async tool call**

Consider a coding agent on `claude-opus-5-6` whose `run_tests` tool needs 4 minutes. It uses async tools, the Claude Messages API feature that lets an application acknowledge a slow call with a `status: "running"` result and report the outcome afterward. Its `tools` list includes the wait tool, `{ "type": "wait_20261101", "name": "wait" }`.

*Start.* Request 1 delivers the user's task, and Claude responds by calling `run_tests`. The application launches the job.

*Right after.* Request 2 adds the running result. Claude tells the user that the tests are under way and calls `wait`.

*The next 4 minutes.* Nothing passes between the application and the API. The `wait` call simply stays unanswered in the application's hands. The API holds no connection during this gap and runs no timeout clock on the call.

*The tests finish.* Request 3 adds an answer to `wait` together with a second result for `run_tests` that contains the outcome. Claude names the test that failed.

The account shows that the whole delay is spent in the application, between two completed requests. Claude's call to `wait` signals that it has nothing more to do or say for now, and the application turns that signal into elapsed time by answering late.

It also shows the price. Sending a result later usually takes an additional request and response, which here is request 2 and its reply. That cost is reasonable for custom tools that run for minutes, such as test runs, builds and jobs on other systems. A tool that comes back in seconds is simpler to handle with one ordinary result.